`resource` is a string field of Claude Code's `inferenceIdpOidc` setting, the managed key that has developers sign in to an LLM gateway with their company accounts on Claude Code v2.1.347 or later. Its value names the gateway that the access token is for. Claude Code sends that value as an RFC 8707 resource indicator.